**Q: Users of my writing assistant complain about the wait before the first word of Claude's streamed answer appears. Thinking is in use, and nobody reads the reasoning text. Any setting for this?**

Set the thinking `display` value to `"omitted"`. The `display` value governs how much of Claude's reasoning comes back to you, and with `"omitted"` the Claude API skips sending thinking text in front of a streamed answer. With that text out of the way, the answer can begin sooner. Keep your cost estimates where they are, however. Hiding the thinking makes the stream faster but not the response cheaper, because the full thinking is billed whichever `display` value you choose.